To save time, a developer at a moving company wrote a script that opens one conversation with a test agent, using a credential limited to viewing quotes, and fires every permission check through it. The agents run on self-hosted Claude Managed Agents, with a Keycloak realm as the authorization server for the workload authorization grants that the deployment signs.

The script breaks two requirements of the realm tests. Each tool call made during testing needs a new session, and each needs a vault credential with every scope of the MCP server. This covers the call made while a setting is changed and also the call after the undo, which must work.

The fix is to start a fresh session before every call and to swap the quote-viewing credential for one with every scope. The result then appears in that session's deployment log.